# Deployment briefing: network exposure of the Sentry autofix host

**Subject.** The Sentry autofix quickstart for Claude Managed Agents includes a host server of about 600 lines of TypeScript. It receives Sentry webhooks and creates one agent session per issue, and the session reproduces the bug, fixes it and produces a pull request. This briefing covers which of the host's routes should be reachable from outside.

**The route to publish.** Sentry deliveries arrive at `/webhooks/sentry`. The webhook route is written in `src/app.ts`, which does three things: it checks the signature, filters the deliveries, and answers with status 202. The code for webhook signatures and payload parsing sits in a separate file, `src/sentry.ts`.

**The route to keep private.** `GET /` returns a list of the fixes that the running process has started, and the list includes the agent's summary of each one. No authentication protects it. The missing auth on this route is the reason the server binds to loopback, the address reachable only from the same machine, by default.

**Advice from the quickstart's README before deploying:**

1. Configure the tunnel or proxy so that it exposes `/webhooks/sentry` and nothing else.
2. Leave `HOST` set to `127.0.0.1`.
3. Change `HOST` only after putting auth in front of the other routes.

The two routes differ in one respect that matters here. The webhook route verifies a signature on what it receives, while `GET /` shows its fix list and agent summaries to anyone who can reach it.